**Writing a conflict branch that survives reworded errors**

Consider a tool that edits agents in the beta Claude Managed Agents API and needs a special path for requests rejected because they clash with the resource's present state. If the branch depends on a phrase in the error text, a rewording of that text can stop it from firing. The condition to test is HTTP status 409. Matching on the `message` field is the approach to avoid in every case.